`ant apply` is a command of the Anthropic CLI (`ant`) for managing resources as code. It first shipped in version 1.30.0, released on 2026-09-03. At that release it covered five kinds of resource: agents, skills, environments, memory stores and deployments. Vaults were not part of the original set, and support for them followed in version 1.34.0 on 2026-09-18.

```
ant apply
```